Tomás, a support analyst, keeps a text file of access tokens for the scripts he has cobbled together. Some expire, some get lost, and he dreads adding more just so Claude can look things up in the company's systems.

He can skip that step by using desktop extensions in Claude Desktop. These are installable packages that run Model Context Protocol (MCP) servers, which connect Claude to tools and data, locally on his machine. Desktop extensions automatically use existing SSO (single sign-on) and browser sessions, so no token management is required. The sign-in that Tomás already has is what the extension relies on. His credentials also stay securely on his own device, and the text file of tokens gains no new entries.